A developer at an architecture studio connects Claude to a Model Context Protocol (MCP) server whose tools produce pictures of floor plans. Her Go application has always treated every tool result as text, and she wants the pictures to come through too.

Images in MCP tool results arrived in version 2.25.0 of the Anthropic Go SDK on 2026-12-18. To enable them, she sends the beta header `mcp-client-2026-11-21` in place of the earlier MCP beta headers.

Her result handling needs a change as well. In the beta types, the items of `mcp_tool_result` content became text or image blocks with that release. A loop that assumes each item is text has to check each item's type first, then handle text blocks and image blocks separately.